**Leaving thinking blocks behind when tools or instructions change**

A conversation on a Claude API message thread (beta header `message-threads-2026-08-12`) can contain thinking blocks from earlier replies. When the model is one with preserved thinking and you want a new tool list or system prompt, the new thread should begin without those blocks. A fork of the SDK helper brings them along, which rules it out. What you need is the helper's fields and conversation in a form you can pass to the method that creates a helper, with `system` or `tools` replaced and the thinking blocks left out. `thread.params` provides that.